A simpler pipeline is the reason BM25 results play no part when the Claude Cookbook's contextual retrieval guide, published September 13, 2024, rescores retrieved chunks with a second model. All candidates come from searching the contextual embeddings database, where each chunk was embedded with added context, and the contextual BM25 hybrid search is left out. The guide's figures for this step, called reranking, therefore describe contextual embeddings plus reranking rather than hybrid search plus reranking.